CLI sign-in is the recommended replacement for a legacy workspace API key on Claude Platform when the code runs on your own computer. A workspace key is a Developer API key that is linked to no account and acts as no one. In a cURL request that uses CLI sign-in, the header takes an access token from the `ant` command in place of an API key:

```
Authorization: Bearer $(ant auth print-credentials --access-token)
```

The recommendation applies to local code only. A workload with an identity provider should use Workload Identity Federation.